Setting up a chess-analysis companion in Python, a developer wants Claude Opus 5.6 to discard invalid reasoning instead of failing, and runs an opening request to confirm that the syntax is accepted.

The option is `prefix_mismatch_behavior`, nested in `thinking` under `block_binding`. It governs thinking blocks that fail the prefix check, meaning `system`, `tools`, or an earlier message changed after Claude produced them. It's a beta feature, so the Python SDK call uses `client.beta.messages.create` with the header in `betas`:

```python
client = anthropic.Anthropic()

response = client.beta.messages.create(
    model="claude-opus-5-6",
    max_tokens=16000,
    thinking={
        "type": "adaptive",
        "block_binding": {"prefix_mismatch_behavior": "drop_block"},
    },
    messages=[{"role": "user", "content": "Explain the idea behind the Sicilian Defense."}],
    betas=["thinking-binding-controls-2026-08-01"],
)

print(len(response.input_transformations or []))
```

The count printed is 0. A first turn has no earlier thinking to send back, so `response.input_transformations` is empty. Reserve `"drop_block"` for recovering a failing conversation, because dropping can cost more.